**Q: Newcomer question. The latency workflow keeps talking about "levers". What does the claude-api skill actually record about each one?**

A lever is a kind of change that may shorten the wait per completed task. The `latency-optimize` workflow's levers reference, kept under `shared/latency-optimization/`, gives every lever its own heading and describes four things: what the lever is, when it suits, what it risks and which docs page to fetch.

The last item exists because availability, parameters, headers, limits and prices can change. The workflow takes those facts from a page fetched in the current session, and the fetched page wins over the skill's own guide. A description is also no verdict: a lever stays a proposal until it is measured and your eval shows quality held.